Specific tickets and project milestones can serve as evidence in a performance review, alongside a record of completed work and contributions for the review period. Gathering them depends on a project tracker being connected, a connector shown by the placeholder `~~project tracker`. Under that condition, Claude is directed to pull the work and cite the tickets and milestones by the `performance-review` skill in Anthropic's human-resources plugin.